A junior security engineer is reviewing an automated login to Anthropic that has three checks filled in. He asks his mentor whether an incoming identity token needs to satisfy any one of them or every one.

It must satisfy every one. In the Anthropic Terraform provider (public beta), the `anthropic_federation_rule` data source exposes a read-only `match` block for a federation rule, the authorization rule binding an external OIDC identity to Anthropic. The block holds the conditions that the verified JWT (JSON Web Token) must satisfy for the rule to apply, and all populated matcher fields must pass. There are four fields: `audience`, which checks the `aud` claim; `claims`, exact-match pairs against top-level claims; `condition`, a CEL expression over claims; and `subject_prefix`, which checks the `sub` claim. A token that passes two of his three populated fields and fails the third does not satisfy the rule.